For roughly a minute after each credential change, a wedding photography marketplace sees a burst of rejected calls on the service that screens its employees' Claude prompts. Then the errors vanish by themselves. The developer suspects a caching bug in her own code.

Those calls are genuine stragglers. When the signing secret for Inference hooks (Claude Enterprise organizations only) is rotated, the cutover is immediate, yet requests signed with the previous secret can still arrive for about a minute afterward, along with anything already in flight. During the switchover the AI security server, meaning the HTTPS service that returns verdicts, should accept signatures from both secrets. Given a Python function `verify(secret, headers, body)` that checks a request against one secret and returns a boolean:

```python
valid = any(
    verify(secret, headers, body)
    for secret in (new_secret, previous_secret)
)
```